Plotting token use for a home-renovation planning assistant, a developer notices that the agent's first check with its second model is small, while the check near the end of a long session is far larger. He searches for a caching option to switch on.

The assistant uses the advisor in Claude Managed Agents (beta), a model that the primary thread consults mid-turn. Every consultation sends the advisor the primary thread's conversation so far. A late consultation carries more history than an early one, so it consumes more input tokens.

There is no switch to find. Prompt caching on the advisor's side is automatic, and the setting has exactly two fields, with no `caching` field:

```json
{ "type": "enabled", "model": "claude-opus-5-6" }
```

What he can influence is timing. The agent determines when to consult, and its system prompt can direct it toward major decisions, such as the initial renovation plan, when the conversation is still short.